A follow-up prompt to Claude can raise the design of a document it has already made, such as a travel itinerary. The method is to give specific aesthetic instructions and ask Claude to push beyond defaults. A user might ask it to design like a creative director at a top branding agency, choose a unique color scheme, and tighten the formatting to reduce white space and fit in more detail without losing readability.